**`/v1/compliance/review`: one route in Admin Activity, four in Data Access**

The five routes under `/v1/compliance/review` form the Safety Cases API on Claude Models on Google Cloud (Anthropic managed), and Google Cloud does not log them all in the same place. `POST /v1/compliance/review/cases/{id}/respond`, which responds to a Safety Case, is recorded in Admin Activity audit logs. The four `GET` routes (`cases`, `cases/{id}`, `notices` and `items/{id}`) are recorded in Data Access logs, a log type that remains off until it is turned on.